"Partial" is one of the statuses that the bookkeeping script of `/math-proof:siege`, a skill in the math-proof plugin for Claude Code, assigns to a query. It applies when a worker sub-agent wrote something but never finished. The script then moves the unfinished file to `DIR/{Q}.partial.md`, where `DIR` is the run directory and `{Q}` the query file's stem, such as `round2_q1`. Because of the move, a `.answer.md` file always means a finished answer.